"Offer Enterprise Frontier Safeguards on Amazon Bedrock" replaces the regular Bedrock setup page for one audience: organizations that make Enterprise Frontier Safeguards (EFS) available to their own customers. The regular page, titled "Enterprise Frontier Safeguards on Amazon Bedrock," is for an organization that uses EFS itself and points to AWS's setup guide. The two cases have separate instructions, and EFS on Bedrock is in beta.